`IDENTITY MISMATCH` is a status returned by the `claude-for-financial-advisors:source-extract` subagent in the estate-and-tax-brief skill of Anthropic's Claude for Financial Advisors plugin. The subagent never resolves a household's identity, so this return arrives with candidates. The skill has Claude put those candidates to the advisor and re-dispatch that one read only once the advisor confirms which household is correct. Among all the returns a read can give, this is the only one for which a re-dispatch is right.